# A conversation about checking the numbers with Intuit QuickBooks in Claude

Two partners in a US landscaping business talked about the Intuit QuickBooks plugin, which connects Claude on web or desktop to a QuickBooks company.

**Priya:** What do you actually ask it?

**Tom:** Mostly "Can I cover payroll this month?" It checks whether we have enough cash for payroll and bills. I also ask "Which customers owe me money?" and have Claude draft a reminder email. I can get the profit and loss or cash flow too, and question whatever looks off.

**Priya:** Suppose a number doesn't look right. What then?

**Tom:** I compare it with what QuickBooks itself shows. If the data is wrong in QuickBooks as well, I contact Intuit. Claude can make mistakes, so I check every change before approving it, and tax or financial decisions go to a qualified accountant.

**Priya:** Is Intuit the contact for everything?

**Tom:** No. Intuit handles our Intuit sign-in, the QuickBooks subscription, and the data in QuickBooks. Questions about the Claude account, the Claude plan, or installing the plugin go to Claude support.

**Priya:** And if we want to stop?

**Tom:** We choose what to share with Claude, and we can disconnect whenever we like. You go to claude.ai/plugins, find "Intuit QuickBooks," click the "..." button, and click "Disconnect." For how Intuit handles the data, read Intuit's privacy statement.

**Priya:** What would I ask first?

**Tom:** Try "Catch me up on my books for November."